`claude_*_viewed` activities in the Claude Compliance API Activity Feed, including `claude_chat_viewed`, `claude_file_viewed` and `claude_project_viewed`, mean that a Claude app loaded content from Anthropic's servers. They do not mean that a person viewed it. Every load is recorded, with no deduplication of repeats. The web, desktop and mobile apps load at different moments, sometimes in the background, and can display a cached copy without loading. Counts therefore vary by platform and match neither messages sent nor screens viewed.